# `client.Beta.Messages.NewThread`

`client.Beta.Messages.NewThread(...)` is the Anthropic Go SDK method that creates a message thread, a beta feature that keeps the conversation on the server. It accepts the same things that `New` accepts. Calling it makes no request: nothing is sent until the thread's first turn.

```go
thread := client.Beta.Messages.NewThread(anthropic.BetaMessageThreadCreateParams{
	Model:     anthropic.ModelClaudeSonnet5_6,
	MaxTokens: 1024,
})
```

After this line runs, the API has not yet been contacted.